Sales reps are action-oriented, while managers typically want a holistic view of their team rather than individual accounts, according to Anthropic field marketer Adam Ward. That difference led him to write two templates for Claude. The rep version was a fake weekly update led by a "top three things for the week" list, with items such as upcoming events or recent content to share with customers. The other was a manager roll-up. Both shaped the weekly Slack digest he built with Claude Code.